**Is any validation allowed on a Q&A agent's answers?**

*I've heard not to double-check answers from a document Q&A agent in Claude Managed Agents. Does that rule out my little quote-matching function too?*

Your function is fine. For a Claude Managed Agents (beta) agent that answers one question at a time, the thing to avoid is an extra checking pass by a model, because it multiplies per-answer cost. A check in your own code that calls no model is allowed. Confirming that each cited quote appears word for word in its document is a good example:

```python
def quotes_match(quotes, document_text):
    return all(q in document_text for q in quotes)
```

When an answer fails, you may send it back to the same session, a few times at most.